**What goes in `determination`?**

*Responding to a Safety Case through the API. Which values does the overall outcome take, and can I skip it if I judge each message individually?*

You can't skip it. In a response request to the beta Safety Cases API, `determination` is required, and it's one of two values: `violation` or `no_violation`. It describes the Safety Case as a whole. Per-message judgments go in a separate optional field, `verdicts`, which doesn't remove the need for the case-level value. Your choice also decides what else the request needs. Choosing `violation` makes `policy_categories` required, while with `no_violation` you omit that field or send an empty list.